**Q: The worker that offboards customers has our operator service account's token but no client assertion. Can it still unlink someone from Linked billing?**

It can, through the Claude API's unlink endpoint: `POST /v1/user_profiles/{id}/unlink` on `api.anthropic.com`. That endpoint authenticates with the operator service account's access token, whereas the revocation request to `auth.claude.com` uses your app's client authentication. The token must come from a Workload Identity Federation rule with the `workspace:developer` scope, which is the default.

Add the beta header `user-profiles-search-2026-08-30`. The unlink endpoint requires it, and the revocation request needs no beta header. The call ends every connection of your app on that profile. Linked billing is part of Claude Platform OAuth, a beta that can change and might not suit production use.